Vague directions such as "Format code properly", "Test your changes" or "Keep files organized" give Claude nothing checkable to act on. Versions that someone could verify work better: "Use 2-space indentation", "Run `npm test` before committing", and "API handlers live in `src/api/handlers/`". This precision matters in Claude Code because the place such directions go, the CLAUDE.md instruction file, is not enforced configuration. Claude reads it as context, and how an instruction is phrased influences how dependably it gets followed.